**From files to resource IDs in Claude Managed Agents**

To create an agent and its sandbox environment, write each one as a file that lives in version control, then sync the files to Claude Managed Agents. The sync command is `ant apply`: preview the plan, apply it, and rerun after any edit to update. Pass the specific file paths, since a directory gets walked and anything resembling a resource is created too. The IDs that come back are stored in `claude-lock.json`.

```sh
ant apply --dry-run -v agents/<name>.md environments/<name>.yaml   # changes nothing
ant apply agents/<name>.md environments/<name>.yaml                # asks, then creates
```